**Is it too late to edit this tool's definition?**

For a conversation on a Claude model with preserved thinking, the answer turns on whether anything has referred to the tool yet. Once a message or tool search result has done so, updating or removing it changes `tools` and can invalidate later thinking. Before that moment, a tool that was held out of Claude's context is invisible to the prefix check, so adding, editing, or dropping it is not a change. The setting that holds it out is `defer_loading: true`, and flipping that setting in either direction is itself a change to `tools`.